The author of an official Claude Code plugin records feature usage, and she wants to know what her code will meet on a build where plugin analytics are not running at all.

Those analytics are provided by Claude Code's `telemetry` mod, which the CLI seats only on builds whose own analytics are on. Where the mod is absent, a plugin that calls `$.telemetry` sees one of two things. On an engine without such a noun (a named part of the engine interface `$`), the plugin finds no `$.telemetry` at all. On an engine with a `$.telemetry` noun of its own, the noun exists but its calls queue nothing.

Both outcomes mean the same thing: "no analytics here". The presence of `$.telemetry` therefore does not tell her that rows are being queued.